Sonnet at high effort with prompt caching enabled was one of the configurations measured in the Claude Cookbook's "Cost Optimization on the Claude API" (August 9, 2026). Running the notebook's insurance-claims agent, it passed all 10 eval claims in both trials, at $526 and $548 per 10,000 tasks. Cached Opus at low effort earned the same 10/10 score but cost about $1,205 per 10,000 tasks, so this Sonnet setup came in at less than half that price.